**Filling in the allowed-origins field**

An IT ticket for a ski-resort operations tool lists two fields to update in the company's identity provider, so that staff can use their agent server from a browser. The technician is about to paste the same string into both.

For the console of a self-hosted Claude Managed Agents server, the two values differ by one character. Both belong on the application that was registered for the terminal login, since the console signs people in through it:

```
Redirect URI:  https://cma.example.com/
CORS origin:   https://cma.example.com
```

The application must allow the server's origin for cross-origin (CORS) requests, and the origin is written without a trailing slash. The redirect URI, added as a second one on that application, keeps its trailing slash. Opening the console and signing in with **Continue with SSO** checks the result.